An online furniture retailer blocks outside AWS accounts with an organization-wide policy. Its administrator needs to let Anthropic reach one bucket and prefers the smallest possible opening to an account-wide exception.

The bucket is for customer-owned storage on Amazon S3, a part of Enterprise Frontier Safeguards (EFS, in beta on Claude Platform) that uses a bucket in your own cloud account. A narrower AWS organization policy exception must permit two calls: `sts:AssumeRole` and `sts:SetSourceIdentity`. The callers are IAM roles in Anthropic's AWS account, and their names begin with `anthropic-storage-broker-` or `anthropic-review-broker-`. The administrator writes the exception to cover both calls and both name prefixes. Such an exception should be enough, but Anthropic has seen the **Test setup** check in the Claude Console pass only with the account-wide exception.